The `feature-name-YYYY-MM-DD` convention describes how Claude API beta names typically look; it is not a recipe for composing them. Context editing shows why: its beta name is `context-management-2025-06-27`, which doesn't contain the word "editing". Each feature's documentation states the exact name, and that string is what belongs in the `anthropic-beta` header that enables experimental features. An invalid name brings back a `400` error.

```http
anthropic-beta: context-management-2025-06-27
```